An independent sponsor is about to have Claude estimate the payoff on buying a dental supply distributor. What should he know about the purchase price and the borrowing before he starts?

The returns-analysis skill in Anthropic's anthropics/financial-services repository tells Claude to ask for these figures or extract them from prior analysis.

The entry inputs are entry EBITDA, on an LTM (last twelve months) or NTM (next twelve months) basis; the entry multiple, expressed as EV / EBITDA, where EV is enterprise value; enterprise value itself; net debt at close; equity check size; and transaction fees and expenses.

The financing inputs are senior debt, described by its multiple of EBITDA, its rate and its amortization; subordinated or mezzanine debt, if there is any; total leverage at entry as a multiple of EBITDA; and the equity contribution. A deal with senior debt alone has no subordinated figure to supply.